A developer's Claude app reads a photo of a room and produces a furniture layout image. While checking test scores, she keeps a folder of pictures open in another window and matches filenames to cases by hand.

Evals built with `/claude-api build-eval` have a place for these files. When a flow involves images, screenshots or generated files, the runner saves them as sidecar files, meaning separate files stored alongside the results, and references them through the structured `attachments` slot. The eval report can then show them inline.

Placement depends on direction. The room photo is an input, so its reference goes in `attachments` on the case's row in `results.jsonl`, the file with one JSON object per case. The layout image is an output, so its reference goes in `attachments` on the turn in `traces/<id>_rep<k>.json`, the case's conversation transcript.